The portfolio-monitoring skill in Anthropic's anthropics/financial-services repository, which tracks portfolio company performance against plan, sets a standard for what Claude writes. Its notes state: "Output should be board-ready — concise, factual, no fluff". Preparing board materials is also one of the uses that the skill's description names.